Click to view is a Claude Code feature added in version 2.1.335 (December 3, 2026). Clicking a file path in one of Claude's replies or in a tool row displays that file beside the chat, at the line the path names. The feature has conditions that must all hold: Claude Code is in fullscreen and outside VS Code, it is working in a git repository, and the window is 110 columns or wider.